**Claude Code on Vertex AI used to sit there for minutes when my Google Cloud login had lapsed. Any way to find out faster?**

Update to version 2.1.228 or later. Claude Code 2.1.228, released August 11, 2026, improved Vertex AI credential handling so that expired or missing Google Cloud credentials failed within seconds. Earlier versions kept retrying for minutes, which is the long wait you remember.

The change covered both cases, credentials that have expired and credentials that are absent. It shortened the time until you see the failure; you still need valid Google Cloud credentials to get going again. To see which version you have:

```
claude --version
```